**I've always written cron jobs to refresh tokens. What refresh schedule should I set up for an agent using workload authorization grants?**

You don't need one. With workload authorization grants, a beta feature of Claude Managed Agents that lets an agent reach an MCP server as itself, Anthropic obtains and renews the access tokens for you.

The first token is requested on demand, when a call first needs it, and not when you create the `wag` credential. After that, two events trigger a fresh request: the current token is getting close to its expiry, or the server answers with a 401. Since Anthropic handles both cases, you have no token or secret to create, store, or rotate.